**Looking up one marketplace from an ID in a ticket**

Priya runs internal tooling at a logistics company on Claude Enterprise. A colleague pastes an identifier starting with `marketplace_` into a support ticket and asks what it refers to. Priya wants the record for that one item and nothing else.

The Plugins API, part of the Claude API, has an endpoint for this called Get Plugin Marketplace. It retrieves a single plugin marketplace by its ID:

```
GET /v1/organizations/plugin_marketplaces/{marketplace_id}
```

The path parameter `marketplace_id` is a string that carries the prefix `marketplace_`, so the identifier from the ticket goes straight into the URL. An ID looks like `marketplace_01HxQ3v9KpZ2mTn8RwLc4Ys7`. Priya can make the call because her company is a Claude Enterprise organization. The Plugins API is not offered to Claude Platform (Claude Console) organizations or to organizations with HIPAA readiness enabled.